**Q: So if we use Claude through Amazon Bedrock, our information stays in our own AWS environment and isn't fed into model training. Do I have that right?**

Yes, that is what Anthropic's financial services guide to building autonomous AI agents says. It states that Amazon Bedrock, AWS's fully managed service through which Claude can be deployed, keeps a customer's data within the customer's secure AWS environment. The guide makes two further statements about that information: it never leaves the customer's control, and it never gets used to train models. These points come in the guide's discussion of how Bedrock helps financial institutions ensure security and meet compliance requirements.